Priya maintains a small script for her architecture studio, and she wants it to read project files from the team's Google storage and later push new drawings up. Her first question is where to send the calls and how to identify herself.

The Google Drive API v3 endpoint reference in the google-drive-api skill, part of the google-drive plugin in Anthropic's claude-tag-plugins repository, gives two base addresses. Ordinary requests go to `https://www.googleapis.com/drive/v3/`, and content uploads use `/upload/drive/v3/` instead. Every request carries an access token in the `Authorization` header. A `Content-Type` header is added whenever the request has a JSON body:

```
Authorization: Bearer ${GOOGLE_ACCESS_TOKEN}
Content-Type: application/json          # on any request with a JSON body
```

Priya's read calls therefore need only the first line. A call that sends a JSON description of a new file needs both, and the drawings themselves travel through the upload path.